**Headers helper: re-runs and failures**

The headers helper of a managed MCP server, the executable named in `headersHelper`, also runs again when the server answers HTTP 401 or 403. Claude Desktop on 3P then retries the request once if the headers changed. What happens after a helper failure depends on timing. On an open connection, Claude Desktop keeps the current headers. While the server is connecting, Claude Desktop shows the server as needing authentication.